Anthropic's Enterprise AI Transformation Guide for Life Sciences starts by identifying high-impact AI use cases across four areas: R&D, clinical development, regulatory affairs, and commercial functions. It then walks through how to build business cases that win cross-functional support while meeting compliance requirements.